**Q: I remember Bolt taking StackBlitz to $4M in annual recurring revenue in about a month after adding Claude. Is that accurate?**

That matches what Anthropic reported. "Building AI agents for startups," dated November 3, 2025, said StackBlitz went from zero to $4M ARR (annual recurring revenue) in 4 weeks after integrating Claude into Bolt. The article added that users saw a 99% reduction in application development costs while maintaining production-ready quality. Anthropic cited StackBlitz, alongside Brex, as an example of AI agents letting a company move quickly without the quality compromises that traditionally came with speed.